All outbound traffic from a freight broker's quoting service passes through a gateway that forwards only the methods and paths on its list. A developer adding a prompt-size check for Claude needs to tell the platform team exactly which route to add.

The route is `POST /v1/messages/count_tokens` on the Claude API. This endpoint, called `count_tokens`, returns accurate token counts against Claude models, which a local OpenAI tokenizer such as `tiktoken` cannot provide. The request names a model and carries the messages to measure; the model ID should match the one used for inference, since counts are model-specific.

The Anthropic Python SDK exposes the endpoint as `client.messages.count_tokens`:

```python
from anthropic import Anthropic

client = Anthropic()
resp = client.messages.count_tokens(
    model="claude-opus-5-6",
    messages=[{"role": "user", "content": "Quote 12 pallets, Rotterdam to Lyon"}],
)
print(resp.input_tokens)
```